`browser.toJSON()` and `browser.toolResult(toolUse)` let a developer use the beta browser toolset in the Anthropic TypeScript SDK without the tool runner. The value of `toJSON()` goes in the `tools` of `client.beta.messages.create()`. Each browser `tool_use` in the reply, recognized by `use.toolset_name === browser.toolsetName`, is answered with `toolResult`. A refused or failed action returns an `is_error` result, and from then on the loop must not run that turn's later browser actions.

```ts
const content = 'Not executed: an earlier action in this turn failed.';
const results: Anthropic.Beta.BetaToolResultBlockParam[] = [];
for (const use of message.content) {
  if (use.type !== 'tool_use' || use.toolset_name !== browser.toolsetName) continue;
  const { id: tool_use_id, toolset_name } = use;
  if (!results[results.length - 1]?.is_error) results.push(await browser.toolResult(use));
  else results.push({ type: 'tool_result', tool_use_id, toolset_name, is_error: true, content });
}
```